Flagged message reads on the Safety Cases API, covered by Claude Compliance API error handling, need no API key when they send an access token. The token then decides whether the request authenticates. An access token that is invalid, expired or revoked makes the read return a 401 error, the same status used when a Compliance Access Key or Admin API key fails to authenticate.